# Decision guide: retry, relaunch or repair when a worktree resume fails in Claude Code

This guide covers two messages that appear when Claude Code can't return a resumed session to its git worktree, the isolated checkout it was working in. On an interactive resume, both leave the worktree binding (the session's link to that directory) in place.

**Does the message begin `Could not verify your worktree <path> this time`?** Resume again. The cause is usually transient, and in the meantime the session is running in the current directory without isolation. Should it persist, enter the worktree in a new session to get a refusal message. Read it carefully, since it can name the main checkout's git metadata instead of the worktree's.

**Does it begin `Could not re-enter your worktree <path>`?** Look at where Claude Code was launched, because it couldn't vouch for the worktree from there. Launching from inside the worktree is the most common reason. The rest of the text gives the fix. For the endings `launch from the parent checkout` and `Run the resume from the project checkout`, start from the main checkout; no recreation is needed.

**Is this a `claude -p` run or the Agent SDK?** The same two situations show up as errors, and Claude Code refuses the resume and stops:

- `Error: could not verify worktree <path> for this resume, so the resume was aborted...` stands for `Could not verify`.
- `Error: ...The worktree binding is kept.` stands for `Could not re-enter`.

**Which recovery applies to a non-interactive error?** The refusal ending inside each error is shared with the interactive notices. It maps to the same recovery steps as the endings of `Refusing to use <path> as an isolation worktree` errors.